If Claude Desktop can't reach the inference provider after an update to 18.19841.0 or later, a dead proxy in the local configuration may be responsible. On a device whose MDM profile holds only app-behavior keys, the local `egressProxyUrl` applies unless the profile sets that key or one that pulls it in as related. Deleting the local entry or defining the proxy in the profile resolves it. Under the same condition, users can switch off updates through a local `disableAutoUpdates`.